# How plugins update in local Code sessions of Claude Desktop on 3P

A plugin in Claude Desktop on third-party (3P) can bundle skills, hooks, slash commands, sub-agents and MCP servers, and a marketplace is a source from which plugins are installed. Starting with Claude Desktop 7.37095.0, Claude Code updates plugins in local Code sessions whenever the plugin's marketplace has auto-update on. The user is neither asked nor told. Claude Code leaves the marketplaces in `allowedPluginMarketplaces` alone, so one that the administrator pinned there remains at its pin.

## Which marketplaces update

Auto-update starts out on for most of Anthropic's marketplaces and for Anthropic's list of plugins. In Claude Desktop 20.24353.0 or later, it also starts out on for marketplaces added in Claude Code's managed settings, unless their `ref` is a full commit SHA. All other marketplaces start with it off. A user can switch it on for a marketplace, and so can Claude Code's managed settings or the settings of a repository that the user trusts.

On a third-party install, Claude Desktop doesn't add Anthropic's marketplaces. The official marketplace can still reach the device, because Claude Code adds it the first time a user starts Claude Code in a terminal there.

## What arrives with an update

The hooks and MCP servers of the new version run no later than the start of the user's next Code session. If the new version depends on plugins that are missing, Claude Code installs them. A marketplace can also have Claude Code uninstall a plugin that it no longer lists, and that removal deletes the plugin's saved options and its data folder.